**Which NuGet package is the real Anthropic one for C#? I see a few similar names.**

The one named simply `Anthropic`. As of version 10 and later, that NuGet package is the official Anthropic SDK for C#, the library that lets C# applications reach the Claude API. Check the version number as well as the name: releases 3.X and below of `Anthropic` carried a different library, the community-built SDK from tryAGI. That community project now lives under the name `tryAGI.Anthropic`. So `Anthropic` at version 10 or higher is the official SDK, while `tryAGI.Anthropic` is the community client. To add the official one, run `dotnet add package Anthropic`.